Claude Managed Agents doesn't currently offer the browser use tool. That tool, declared as `browser_toolset_20260801`, is the Claude Platform client toolset through which Claude navigates, reads, and acts on webpages in a browser run by the developer's application. It is enabled by adding its entry to the `tools` array of a Messages API request, with the application running each browser call itself, and for now it isn't available within Managed Agents.